A bootcamp student named Tomás has copied a path, `/archive_files`, into his first script and cannot tell what belongs in front of it. He also wonders where the machine-readable definition of all these calls is published.

Both answers are in the Meetings reference of the partner-built Zoom plugin, kept in Anthropic's anthropics/knowledge-work-plugins repository. It gives the Zoom Meetings API base URL as `https://api.zoom.us/v2`. The endpoints in its tables are listed as paths, so Tomás puts the base URL first:

```
GET https://api.zoom.us/v2/archive_files
```

For the full definition, the reference names the canonical OpenAPI JSON at https://developers.zoom.us/api-hub/meetings/methods/endpoints.json. That is the official Zoom API Hub document the reference mirrors. Authentication details are kept separately, in a file called `authentication.md` that the reference links to.